**Can an outside collaborator use their own Claude on your doc?**

They can, up to the access level you granted. In Claude Docs, a person you invite from outside your organization may have their own Claude work on the doc, and Claude acts with that person's permissions. Before any of this, the collaborator has to sign in, which means having a Claude account. The account requirement covers two groups in Claude Docs: the people you invite and the members of your organization.